During an incident review, Dana sees that a transfer from Claude to an outside service was never acknowledged, and she is about to close the ticket as "nothing was sent". That conclusion would be wrong.

The record is a `claude_file_exported` activity in the Compliance API activity feed (`GET /v1/compliance/activities`). Its `destination_confirmed` field, set when `export_destination` is "connector", reports whether the destination confirmed that it received the whole file. A value of false means only that this confirmation did not come. Some or all of the file was sent, and the destination may have kept it. Dana should treat the export as data that left Claude, and use `mcp_server_id`, the ID of the connector (MCP server) involved, to decide whom to follow up with.